**Q: The 56% drop in alerts at Carvana: that's company-wide, right?**

No, the figure applies to one channel. Anthropic's case study reports that alert volume declined 56% in Carvana's retail science Slack channel. The decline came as Claude Tag, the AI agent that monitors Carvana's alert channels in Slack, helped teams address recurring root causes rather than repeatedly clearing the same alerts. On the retail science team, Claude Tag works out who owns the broken code, tags them, and posts a root-cause analysis in a fixed format that the team asked for. Engineers can then ask it to open the pull request straight from that analysis, in the same thread.